**Our repair crew is quick. Surely the fix itself is where most of our repair time goes, so why would a diagnosis chain help?**

The breakdown-to-next-report skill in the Claude for Manufacturing plugin argues the opposite. Its stated rationale is that the largest component of MTTR (mean time to repair) "is usually not the repair; it is working out what is actually wrong." Note the word "usually": this is the skill's own claim about the typical case. It also points out that the plant is not producing for every minute a machine is down. The chain therefore takes on the diagnostic part, and then makes sure the answer does not evaporate before the morning meeting by carrying it into the next production report.